In the activity log of a patent search agent, a sentence appears that nobody on the team wrote: `This part of the response was interrupted before it finished.` It is always the last block of a `claude-mythos-5-2` response.

The block is a stand-in progress update. Progress updates (beta) are `thinking` blocks with Claude's notes between tool calls. When a response stops on `max_tokens`, `model_context_window_exceeded` or `stop_sequence` shortly after a tool call or result, its final block can be an update that takes the place of the unfinished work.

With thinking `display` set to `"updates"` or `"summarized"`, the text is exactly that sentence, so the log can match it and label the run as cut short. With `"titles"`, a newline follows it. With `"omitted"`, the block is empty and there is no text to match. With Resumable Messages turned on, the response has no such block.